**Our content is mostly PDFs and files we've already uploaded, plus hits from our own search. I thought Claude API citations only handled plain text. Do we have to convert everything?**

No, plain text is only one of the supported inputs. Citations, which attach quotes and their locations to Claude's answers, also work for PDFs and for files you uploaded with the Files API. They work in search result blocks too, which are the blocks that carry the results of a search your app runs.

One limit matters for your PDFs: Claude can cite only text. An image inside a PDF can't be cited, and neither can a scanned PDF that has no text in it. For PDFs that do contain text, each citation locates its quote by page number.